**`isLocalDevMcpEnabled`, `allowedPluginMcpServers` and `managed-mcp.json`**

`isLocalDevMcpEnabled` set to `false` and `allowedPluginMcpServers` can each stop servers listed in Claude Code's `managed-mcp.json`. For third-party deployments, Claude Desktop v3.1623.4 (2026-10-22) changed which servers they stop. A local MCP server that uses `${VAR}` only in its `env` values runs from that release on. A local server with a variable in its command or in its arguments is still stopped.